Freight brokers use an agent that pulls carrier quotes with tools, thinking enabled, on a Claude Opus model older than 4.5. Costs look steady while the agent loops through lookups, then climb whenever a broker types "try rail instead."

Check `usage.cache_creation_input_tokens`, the Claude API count of tokens written to the prompt cache. A jump on exactly those turns, where an ordinary user message follows tool use, matches thinking-block stripping. Opus models before 4.5, Sonnet models before 4.6 and Haiku models through 4.5 remove the previously cached thinking blocks from context on such a request. Caching is a prefix match, so the messages after the first removed block are no longer cached and get written again.

Opus 4.5 and later, Sonnet 4.6 and later, and Claude Haiku 5.5 preserve previous-turn thinking blocks by default, so the broker's message keeps the messages cache valid on those models.